A stock-photo library has a backlog of 200,000 short captions to rewrite into search keywords. The developer's script opens a live stream to Claude for each caption, waits for it to finish and moves to the next, although nobody is watching the words arrive.

Streaming on the Claude Messages API delivers a response incrementally, which serves a reader who wants to see output as it is produced. This job has no such reader. Claude Platform's feature for it is batch processing, which handles large volumes of requests asynchronously when real-time responses aren't needed.

Two traits decide the fit: the volume is high, and the results can wait. The caption backlog has both, so it moves to batch processing. The library's live "describe my upload" box, where a contributor is waiting on the reply, keeps using `"stream": true`.